An organization that needs more throughput from Claude's web search tool, for example to run search-heavy jobs in the Message Batches API, requests an increase by contacting sales. Both steps, checking the current web search limit and reaching sales, happen in one place: the Claude Console's Rate limits page (platform.claude.com/spending/rate-limits).